Ines, a payroll clerk, has built up months of chats with Claude in Excel and wants a clean slate before the new fiscal year. She had been thinking of uninstalling the add-in to wipe them.

Reinstalling the same add-in leaves the data intact, so that would not work. Claude for M365 has a control for this in the add-in's settings. Under "Chat history", Ines selects "Delete all". It removes every saved conversation for her user in that Office app and starts a new chat.

The scope is one app. Running it in Excel clears her Excel conversations, so she would repeat it in Word to clear those. In Claude for Outlook the button reaches further: "Delete all" there also deletes what Claude has learned about the user's writing.